**Q: What does the corporate-legal board-minutes skill pull out of an agenda and slide deck?**

Four things. The skill, part of the corporate-legal plugin in Anthropic's claude-for-legal GitHub repository, instructs Claude to extract:

1. The agenda items, in order.
2. Any resolutions proposed.
3. Any exhibits referenced, such as management presentations, financial reports, legal memos and valuations.
4. Any votes expected.

To find the proposed resolutions, Claude is told to look for board approval language: "approve," "authorize," "ratify," "adopt" and "elect." An agenda line asking the board to ratify an earlier action, for example, carries one of those words and would be treated as a proposed resolution.